# Code review: ordering key for an MCP App cart widget (TypeScript)

The change makes older copies of a cart widget disable themselves when Claude calls `show_cart` again in a conversation. The submitted widget code ranks copies like this:

```ts
await app.connect();
const orderKey = Date.now();
```

**Blocking: the key measures mount time.** Mount order and tool-call order can differ. When a user reopens a stored conversation, Claude mounts widget cells lazily as they scroll into view. An older cart can mount after a newer one, take the later timestamp, and win the election.

**Suggested fix.** Create the key in the tool handler, registered with `registerAppTool` on your MCP `server` object, and return it in `structuredContent` (the tool result's typed JSON payload) next to the usual output:

```ts
import { registerAppTool } from "@modelcontextprotocol/ext-apps/server";
import { z } from "zod";

let callSeq = 0;

registerAppTool(
  server,
  "show_cart",
  {
    title: "Show cart",
    description: "Render the user's shopping cart as an interactive widget.",
    inputSchema: { items: z.array(z.string()).optional() },
    _meta: { ui: { resourceUri: "ui://cart-demo/cart.html" } },
  },
  async ({ items }) => {
    const list = items ?? [];
    const seq = ++callSeq;
    const createdAt = Date.now();
    return {
      content: [{ type: "text", text: `Cart rendered with ${list.length} item(s).` }],
      structuredContent: { items: list, seq, createdAt },
    };
  },
);
```

`Date.now()` now runs on the server during the tool call. Claude saves the tool result to the conversation transcript when it calls the tool, so `seq` and `createdAt` are written there at that point, rather than being produced when an iframe happens to mount.

**Follow-up before release.** `callSeq` is a per-process counter and is acceptable for a demo. For production, base the key on durable data, such as the cart's database row ID or a version number on the record.